`/ai-governance-legal:use-case-triage` is the command that runs the use-case-triage skill in the ai-governance-legal plugin of Anthropic's claude-for-legal repository. Its argument is a description of the proposed AI use case, or the word "batch" when there is a list to triage. The skill's own example is:

```
/ai-governance-legal:use-case-triage "Sales team wants to score leads with AI automatically"
```

The skill is also meant to be used when a user says "triage this use case", "can we use AI for X", "is this approved" or "what do we need to do to use AI for X".